Free, standard and premium tiers are coming to a résumé-polishing site that has run entirely on Claude Opus 4.6. The founder wants to see where that model sits on price, and whether a cheaper choice means a smaller token window.

Ordered by base price per million tokens, input then output:

| Model | Input / output |
| :-- | :-- |
| Claude Fable 5.2 | $8 / $40 |
| Claude Opus 4.6 (legacy) | $5 / $25 |
| Claude Opus 5.6 | $4 / $20 |
| Claude Sonnet 5.6 | $2 / $10 |
| Claude Haiku 5.5 | From $0.10 / $0.50 |

Only Claude Fable 5.2 costs more than Claude Opus 4.6; the other three current models cost less. The Claude Haiku 5.5 figure is a starting price. Token limits do not separate the tiers, because all five models have a 1M-token context window and a 128K max output on the synchronous Messages API.